What counts as a repeat in a fallback chain is the resolved model. If two entries in a Claude API request's `fallbacks` list end up resolving to the same model, the request fails with status 400 until one of them is removed. Server-side fallback, the beta behind that field, reports the later entry's index and value in this message: `` `fallbacks[{index}].model` '{entry}' duplicates an earlier entry in the fallback chain.``